Governance or evaluation is the choice that separates the two control planes on Anthropic's partner list for Claude OpenTelemetry traces. Both pair that second capability with observability. If evaluation in a unified AI control plane matters most, the matching partner is Databricks. If built-in governance in an agentic control plane matters most, the matching partner is Snowflake. Traces of Messages API requests, tool uses and Managed Agents sessions reach these platforms over OTLP, the OpenTelemetry Protocol.